What context editing does on Claude Platform is take old `tool_result` blocks out of the conversation history after they have served their purpose. These blocks hold the outputs of earlier tool calls. A long agent loop might generate hundreds of such intermediate results, each useful when it arrived and unneeded later. Context editing trims them while the same conversation carries on, so no restart is required.